**Dialogue: keeping a long-lived Claude Fable 5.2 research assistant healthy**

*Priya:* Our research assistant holds conversations that last for weeks. The old code trims them by cutting messages out of the middle. Can that stay on Claude Fable 5.2?

*Tomas:* I'd replace it. Editing earlier messages invalidates later thinking blocks, and the Messages API rejects such a request by default. Shorten with context editing, or with compaction that keeps no earlier turns after the summary. Neither route triggers that error.

*Priya:* And between those operations?

*Tomas:* Only append. An append-only history keeps the cache hit rate high and loses no thinking.

*Priya:* The system prompt also has two sentences we copied from the Prompting Claude Opus 5.5 guide, telling the model that an earlier answer is done and to think about the new message.

*Tomas:* Those come out for this product. When Anthropic tested them at `high` effort, Claude Fable 5.2 thought less on follow-up questions and was far less likely to point out errors in its previous answers. Our users need it to keep re-examining earlier findings. In a product without that need, I'd still test whether it flags its own mistakes before using the lines. Make the removal in new conversations only.

*Priya:* The memory file is long too, and I don't recognize half of the warnings.

*Tomas:* The model may have written some of them. Before migrating, delete cautions whose reason is gone, and give each absolute rule a scope and a reason. If an instance is already stuck, consider restarting it with trimmed memory and notes.